**Q: I've sat through plenty of webinars that stay at the slide-deck level. Does Anthropic's Agent Skills one get into how Skills work internally, and does it show anything running?**

It does both. "Agent Skills: Transform Claude from Assistant to Specialized Agent," Anthropic's on-demand webinar, covers the technical architecture behind Skills, the reusable workflows that make Claude a specialist. The under-the-hood material runs from Claude's VM (virtual machine) environment to skill loading and execution patterns. For seeing things run, the session includes live demonstrations of two kinds of skills, pre-built ones and custom ones. Document creation and custom workflow automation are the demos it names.